**Q: On our Linux host, a sandboxed Claude Code session can no longer edit files in the self-hosted runner's base directory. It could last month. How do we get access back?**

Claude Code 2.1.345 (December 10, 2026) made a breaking change to who can edit a self-hosted runner's `--base-dir`, the folder given with that flag. It applies on macOS and Linux. Other sandboxed sessions now have two routes to editing that folder: they can start in it, or they can allow it in user or managed settings. Either launch your session from inside the `--base-dir` folder or add the allowance, and note that the release notes named user and managed settings as the places to allow it.